During code review at a logistics company, Imani noticed that a colleague's function for granting higher spending caps treated every outcome as either success or one named failure. Any other response would fall through unhandled.

The function calls the Claude API's Approve Spend Limit Increase Request endpoint, which moves a pending request to `approved` and sets a per-user limit at the given `amount`. Her colleague had handled `sandbox_egress_restricted`, the one code specific to this endpoint, returned with HTTP status 403 in `error.details.error_code`. That code is not the full set of possible failures. Like any method of the Claude API, `POST /v1/organizations/spend_limit_increase_requests/{spend_limit_increase_request_id}/approve` can also return the general HTTP errors. Imani asks for three paths: the HTTP 200 success, the 403 carrying `sandbox_egress_restricted`, and a default path for the general errors.